**We've been doing informal side-by-side listens on our voice models. What test formats does Woodstitch actually support?**

The Woodstitch — Human TTS & Voice AI Evals plugin in the Claude marketplace offers four kinds of blind evaluation by paid human listeners. The first is pairwise preference, which is closest to the side-by-side listening you already do. The second and third are MOS and CMOS. The fourth is human-vs-AI detection. Whichever format you choose, Woodstitch reports the results with confidence intervals, so you get a measure of uncertainty alongside each outcome. All four apply to text-to-speech audio, and in each case the listeners judge blind.